**Q: Experienced with the Zoom web SDK but new to Component View. How do I point it at zoomgov, and can I change where the AV libraries load from?**

Both are handled by customization options of `client.init()` in Zoom Meeting SDK Web Component View. The Component View skill in the partner-built Zoom plugin for Claude lists three. `webEndpoint` is a string, set to `'www.zoomgov.com'` for ZFG. `assetPath` is a string that gives a custom path for the AV libraries. The third, `customize`, is an object holding UI customization options. For ZFG, the call looks like this:

```javascript
await client.init({
  zoomAppRoot: element,
  webEndpoint: 'www.zoomgov.com',
});
```

In this call, `element` is the container for the meeting UI.